Authentication for an MCP (Model Context Protocol) server never goes into the agent definition in Claude Managed Agents, a beta feature. The agent, which is the persistent object created once and referenced by ID, records only which server to use and where it lives. Credentials are kept in a vault, and each session picks them up when it is created. In the Python SDK, the declaration is the agent's `mcp_servers` list, and the credentials arrive through the session's `vault_ids`:

```python
session = client.beta.sessions.create(
    agent=agent.id,  # this agent declared mcp_servers, without auth
    environment_id=environment.id,
    async_tools={"type": "enabled"},
    vault_ids=[vault.id],
)
```